**`ALLOWED_ORIGINS` replaces the MCP Inspector's default list**

`ALLOWED_ORIGINS` sets the browser origins that the MCP Inspector accepts. Its value replaces the default list and is not merged with it. Every origin that you will browse from has to appear, including the loopback forms that you want to keep using:

```
ALLOWED_ORIGINS=http://localhost:6274,http://127.0.0.1:6274,http://192.168.1.50:6274
```

This example covers `localhost`, `127.0.0.1` and one LAN address, all on port `6274`.